**Where is the error code when an SDK call for EFS storage fails?**

*Our Ruby job calls the Admin API to set up customer-owned storage for Enterprise Frontier Safeguards. When a call is refused, how do we get at the details? We have a similar job in PHP, so I'd like to know if it differs.*

Read the text of the error. A refused request makes the SDK call fail, and that error's text contains the entire response body. Inside it, look for `error.details.error_code`.

Ruby and PHP match on this, as do the Python, TypeScript, C#, Go and Java SDKs. Rust is the exception: its error text doesn't include the body, so you call `error_code()` on the API error instead. All of this concerns Enterprise Frontier Safeguards (EFS), which is in beta.